# Code-Based Grading: Checking Claude's Code With Code

An evaluation of a prompt that asks Claude to write code has to answer more than one question. A response can read sensibly and still be unusable, because it arrives wrapped in explanation or because it does not parse. Code-based grading, a technique taught in Claude Academy's Building with the Claude API course, addresses this by verifying that the generated output has valid syntax and follows the correct format.

Three criteria are in play, and they are split between two graders.

The **code grader** is ordinary program logic, written in Python in the course. It is responsible for two criteria:

- **Format.** The response contains only the type of code that was requested (Python, JSON or Regex) and no explanations.
- **Valid Syntax.** The output parses correctly as the language it was meant to be.

The **model grader** takes the third criterion, **Task Following**, which asks whether the response directly addresses the request and is accurate. A function that parses cleanly may still solve the wrong problem, so this judgment is kept out of the code grader. Used together, the two graders give a comprehensive evaluation.

Syntax checking follows one pattern for every format. A validator removes surrounding whitespace with `text.strip()` and attempts to parse what remains. Success earns a perfect score of 10, and a parsing error earns 0. The Python validator shows the shape:

```python
import ast

def validate_python(text):
    try:
        ast.parse(text.strip())
        return 10
    except SyntaxError:
        return 0
```

There is no partial credit in this pattern: an output either parses or it does not.